Daniel's startup uses more than one coding agent on the same inventory app. He keeps explaining to each one how to start the app and check that a feature works, and he has little to look at afterward to confirm that the check happened.

The E2e plugin in the Claude plugin marketplace includes create-verification-skill, which fits this problem. It generates two things on top of e2e, the testing tool that the plugin installs: a feature map and a skill named on the pattern verify-<app>, where <app> stands for the application. The skill is project-local.

According to the plugin's listing, the aim is that any coding agent can launch the app, run a smoke doctor check, exercise features over e2e mcp or through tests, and keep evidence. That last ability gives Daniel something to review. The listing also says the plugin asks before writing skills, so he can expect a question first.